**Tried renaming a federation rule to "Prod Deploy" via the Claude API. What names are actually allowed?**

That one doesn't fit the format, because `name` is a slug identifier rather than a display label. On the Update Federation Rule endpoint (`POST /v1/organizations/federation_rules/{federation_rule_id}`), it may contain lowercase letters, digits and hyphens, and it must be 1 to 255 characters long. A valid version looks like this:

```json
{"name": "prod-deploy-pipeline"}
```

The value replaces the rule's current name and has to be unique within your organization; reusing a name that another rule holds returns 409. On shared issuers (GitHub Actions, GitLab, Buildkite, Terraform Cloud, Google), a rename also needs a conforming `match` if the stored one doesn't yet constrain tenant identity.